**`enforcement.fail_closed_on_error` (Claude apps gateway)**

The `enforcement` block of a Claude apps gateway's `gateway.yaml` controls how spend-limit checks behave when the Postgres store is unavailable. Its field `fail_closed_on_error` defaults to `false`, so enforcement fails open and inference stays up during an outage. Setting `true` fails closed: over-cap developers are blocked, but so is everyone else if the store is unreachable. The value `true` requires an `admin:` block.

```yaml
admin:
  admin_groups: [platform-finops]
enforcement:
  fail_closed_on_error: true
```